**Q: Do I have to hit save before asking Claude to look at a file in VS Code? I assumed it would read the stale copy on disk.**

With default settings, you don't. The Claude Code VS Code extension has a setting called `claudeCode.autosave`, which is `true` out of the box. While it's on, the extension auto-saves files before Claude's Read, Edit, and Write tools run.

Those three tools are the trigger for the save. If you'd prefer that the extension not save files for you at that point, search VS Code's settings for `claudeCode.autosave` and turn it off.